A platform engineer at a finance company runs a Model Context Protocol (MCP) server that builds reports. Urgent quarterly summaries wait behind routine jobs because the gateway cannot tell them apart without parsing JSON bodies.

SEP-2243 (HTTP Header Standardization for Streamable HTTP Transport, created 2026-02-04, status Final) lets the server expose a priority parameter so that infrastructure can prioritize certain requests. In the `inputSchema` of its `generate_report` tool, the server annotates a string parameter with `x-mcp-header`, which names the header to mirror it into:

```json
"priority": {
  "type": "string",
  "description": "Request priority: low, normal, or high",
  "x-mcp-header": "Priority"
}
```

When a `tools/call` request passes `"priority": "high"`, the client sends these headers:

```http
Mcp-Method: tools/call
Mcp-Name: generate_report
Mcp-Param-Priority: high
```

The SEP records the design as accepted, so the engineer should confirm requirements against the current MCP specification.